An application that sends events into a Claude Managed Agents session on Claude Platform on AWS calls `POST /v1/sessions/{id}/events`. The same application might change the session's resources with `POST /v1/sessions/{id}/resources`, or with `POST` and `DELETE` on `/v1/sessions/{id}/resources/{id}`, and archive a thread through `POST /v1/sessions/{id}/threads/{id}/archive`. CloudTrail treats these calls as Data events, and the AWS IAM action that permits every one of them is `UpdateSession`.